A publishing house runs a manuscript-formatting agent on self-hosted Claude Managed Agents on Kubernetes, with `egress.mode: closed`. Last week, another team edited the cluster's network policies. The agent's pods still come up normally, so the developer concludes that name lookups remain blocked.

A clean start isn't enough to show that. Each sandbox, the pod where agent tools run, performs startup checks and refuses to start if it can connect to an address that should be blocked. Those checks can overlook cluster DNS access that comes from a network policy covering all pods, and such access lets sandbox code send data out in lookups.

The documentation in your release's archive contains DNS checks for this. Run them at install time and again after each policy change. In `closed` and `gateway` modes, also exclude pods labeled `anthropic.com/role: sandbox` from policies that give all pods cluster DNS.